**Q: Relay mode for the Managed Agents MCP server quickstart (TypeScript): what call order does it prescribe?**

Relay mode is the set of Project custom instructions that the quickstart in anthropics/claude-quickstarts recommends, so that the Claude in the chat window forwards messages to a backend Managed Agent. On the first user turn the order is:

```
list_agents (if needed) → create_session → send_message(user text verbatim) → wait_for_idle → return the reply verbatim
```

Later turns use a shorter sequence:

```
send_message → wait_for_idle
```

Two prohibitions come with the sequence, in these words: "Do not answer from your own knowledge, and do not paraphrase the backend's reply." The user's text therefore goes in unchanged, and the `reply` from `wait_for_idle` comes out unchanged.